A restaurant's purchasing assistant, built on Claude Opus 5, has one custom tool that spends minutes collecting text from suppliers' web pages and another that submits an order and pays for it. The developer wants both to run in the background while the chef keeps asking questions.

Async tools on the Claude Messages API provide that: the application answers a slow call with a `tool_result` block marked `status: "running"` and sends the outcome later. This design has both traits that call for safe handling of async tool output. The supplier pages are text from outside the developer's control, and the order tool takes a risky step.

The need is greatest for risky steps, with a payment and a deploy as typical examples. Anthropic's guidance, "Handle async tool output safely", should be read before building, not after the payment tool is wired in.